**How a schema can leak candidate codes**

An extraction worker that reads the entire schema will also read any list of candidate codes written into it, even when that list was intended only for later validation. Listing such codes as an enum in `check.values` therefore counts as a leak, according to Anthropic's clinical-note-extract skill in anthropics/healthcare. The skill's rule for its validation key, `check`, is that the answer being extracted from the clinical note should stay out of it.